**Human-agent teams in healthcare**

Building teams that combine people with AI agents is the subject of a healthcare item on the Claude Resources page. The tool behind those human-agent teams is Claude Tag, and three organizations are named as building them with it. Those healthcare organizations are Tennr, Medallion, and Insight Health.